Claude Tag sends a gateway's identity token to one host and no other: the host of the gateway itself. An admin who wants the same connection to cover additional hosts, or a wildcard pattern of them, can't configure that. The setting that holds this restriction is the gateway connection's Allowed websites, which in Federated agent access always equals the gateway's host exactly.